Titles of tasks and Code sessions, and the paths of folders, can show up outside Claude Desktop on third-party (3P), for example in Spotlight and the Dock menu on macOS, the taskbar jump list on Windows, and folder menus. The app adds these entries itself. Removing them has a cost: `claude://` links no longer open the app, and signing in to a plugin server outside **Code** depends on them. The setting that does both is `disableDeepLinkRegistration`, set to `true`.